When a question starts from a protein, enzyme, or receptor instead of a molecule, Claude can look that biological target up in the ChEMBL database using its gene symbol, its name, or the organism. What comes back includes cross-references to UniProt and other databases, along with protein accessions and Gene Ontology annotations. The ChEMBL connector's tool for this kind of query is called `target_search`.